**The server is up, but Claude says it is out of reach**

Tomás runs an MCP server for a library catalog. His uptime monitor is green, yet Claude shows "Couldn't reach the MCP server" when he tries to connect it. He assumes a network outage and restarts the machine twice with no change.

The wording misleads him a little. Claude shows this connector error whenever it cannot complete the connection handshake, and that is not always a network failure. A healthy server can still trigger it. One cause is a hostname that resolves to a private IP address, which Claude rejects before sending any request. Another is a firewall or web application firewall (WAF) that blocks Anthropic's traffic before the application sees it. Tomás should work through the causes in order: first check what his hostname resolves to from outside his network, then look for blocked requests in his edge or CDN logs.